**Q: We're a platform team and already run a few MCP servers internally. What do companies actually build `.mcpb` bundles for? I'm trying to see whether it's relevant to us.**

It probably is, because one of the common patterns matches your setup. Organizations often build MCP Bundles (MCPBs) as secure proxies to internal MCP servers: the bundle's server runs on the user's machine through Claude Desktop, over stdio, with access to local and internal resources.

Two other uses are common. One is access to internal documentation. The other is connecting development tools while preserving the organization's security architecture. An MCPB is a `.mcpb` zip archive containing the local server and a `manifest.json`, so each user installs it in Claude Desktop with a single click.